A finance analyst at a publishing house needs Claude API token counts for October only. His script downloads a wide span of usage and then discards unwanted rows in a spreadsheet.

The script calls the legacy endpoint `GET /v1/organizations/usage_report/messages`, which can apply the date window itself. The required `starting_at` parameter, an RFC 3339 timestamp, returns time buckets (reporting intervals) that start on or after it. Each bucket is snapped to the start of the minute, hour or day in UTC. The optional `ending_at` timestamp keeps only buckets that end before it.

```bash
curl -G https://api.anthropic.com/v1/organizations/usage_report/messages \
    -H 'anthropic-version: 2026-10-21' \
    -H "Authorization: Bearer $ANTHROPIC_API_KEY" \
    -d 'starting_at=2025-10-01T00:00:00Z' \
    -d 'ending_at=2025-11-01T12:00:00Z' \
    -d 'limit=31'
```

Here `limit=31` allows 31 daily buckets, and the midday `ending_at` falls after the October 31 bucket ends. New integrations should use `GET /v1/organizations/analytics/usage`.